`${CLAUDE_PROJECT_DIR:-.}` is the form with a default value that Claude Code needs when `CLAUDE_PROJECT_DIR` appears in the `command` or `args` of certain stdio MCP (Model Context Protocol) server entries. A default like this is required for `${VAR}` expansion in a project-scoped `.mcp.json` entry and in a local- or user-scoped entry in `~/.claude.json`. The reason is that the variable is set in the server's environment, not in Claude Code's own. MCP configurations provided by plugins are the exception: they substitute `${CLAUDE_PROJECT_DIR}` directly with no default.